# Glossary: the fields behind Claude's fallback credit

**Fallback credit.** A beta feature of Claude Platform, with the beta header value `fallback-credit-2026-07-01`. A request that a Claude model refuses can come back with a credit token, and a retry on a fallback model redeems it.

**`stop_details.fallback_credit_token`.** The credit token on the refusal. It is `null` when the refusal doesn't qualify. The retry carries it in the `fallback_credit_token` request field.

**`stop_details.fallback_has_prefill_claim`.** A companion field on the refusal that bears on which form the retry takes. A value of `true` doesn't force you to continue the partial response: resending the unchanged request redeems the token as well, except when server or MCP tools ran before the refusal. On some cloud platforms the field is absent even though the token has a value, so parse it as optional.

**Token fields.** The two `stop_details` fields above, taken together. Any of four betas turns them on: `fallback-credit-2026-07-01`, `fallback-credit-2026-06-01`, `server-side-fallback-2026-07-01` and `server-side-fallback-2026-06-01`. With streaming, both show up in the final `message_delta` event, so a client that stops reading early misses them.

**Object form.** A way of sending the token field as an object. Of the four betas, `fallback-credit-2026-07-01` alone enables it.

**Outcome.** The `usage.fallback_credit` object, which reports how the redemption went. Like the object form, it comes only with `fallback-credit-2026-07-01`. The other three betas return tokens but provide no outcome object.